**Showing several shared screens at once in a Zoom web app**

Displaying more than one shared screen needs version 2.2.10 or later of the Zoom Video SDK for Web. The app finds out who is sharing, obtains one element per sharer, and appends every element to a container on the page. On the media stream (`stream`), the list comes from `getShareUserList()` and each element from an awaited `attachShareView` call with that sharer's `userId`. The upper limit on how many views can be rendered is reported by `stream.getMaxRenderableShareViews()`, per the Zoom plugin's screen-share guide (anthropics/knowledge-work-plugins).

```javascript
const sharers = stream.getShareUserList();
for (const sharer of sharers) {
  const element = await stream.attachShareView(sharer.userId);
  document.getElementById('multi-share-container').appendChild(element);
}
```